**Scripting the image builds for self-hosted Claude Managed Agents on Kubernetes. Can one loop swap the Dockerfile path for all three?**

Only for two of them. The server and dispatcher images each take `-f` with a Dockerfile path and use `.` as the build context. The sandbox image takes no `-f`, and its build context is `kubernetes/sandbox`.

Run these from the top directory of the extracted release archive. `PLATFORM` is your nodes' architecture, such as `linux/amd64`, `REGISTRY` is a registry that the cluster can pull from, and `TAG` is the release's version.

```bash
docker buildx build --platform "$PLATFORM" -f kubernetes/server/Dockerfile -t "$REGISTRY/cma-server-image:$TAG" --push .
docker buildx build --platform "$PLATFORM" -f kubernetes/dispatcher/Dockerfile -t "$REGISTRY/cma-dispatcher:$TAG" --push .
docker buildx build --platform "$PLATFORM" -t "$REGISTRY/cma-sandbox:$TAG" --push kubernetes/sandbox
```